**Q: Merge is on for our Claude Code managed settings. Our `apiKeyHelper` lives in a lower-priority source and nothing above it sets one, yet it's ignored. Why?**

`apiKeyHelper` belongs to a group of keys that `managedSourcesBehavior: "merge"` (Claude Code v2.1.242 or later) doesn't combine. Claude Code reads them only from the source it would select under `"first-wins"`, so a lower source's value is ignored even when the selected source sets none. Move the key into the selected source.

Other examples in the group are `awsAuthRefresh`, `awsCredentialExport`, `gcpAuthRefresh`, `otelHeadersHelper`, `proxyAuthHelper`, `parentSettingsBehavior`, `modelPicker`, `policyHelper`, `permissions.defaultMode` and `customHeadersHelper`. The last one, `customHeadersHelper`, has an exception for a command set in the same source as `forceLoginGatewayUrl`.